Priya, a backend developer at a small publishing house, had a manuscript PDF on disk and wanted to get it onto Anthropic's servers. Her first attempt wrapped the bytes in a JSON object, the way she sent most API requests.

The method she needs is Upload File, part of the Claude API's beta Files endpoints. It is called with `POST /v1/files`, and its body is form-data rather than JSON. Form-data splits a request body into named parts, and one of those parts carries the binary file. The request declares this format with the header `Content-Type: multipart/form-data`.

```bash
curl https://api.anthropic.com/v1/files \
    -H 'Content-Type: multipart/form-data' \
    -H 'anthropic-version: 2026-10-21' \
    -H "Authorization: Bearer $ANTHROPIC_API_KEY" \
    -F 'file=@/path/to/file'
```

Priya replaces `/path/to/file` with the location of her manuscript and drops the JSON wrapper.